After adding a sample command check to a spreadsheet export agent, a developer finds that ordinary work gets refused. `cd /tmp && pwd` fails, and so does writing a script with `cat > fetch_joke.py << 'EOF'`.

This is expected from Anthropic's example Python validator for the Claude API's bash tool (`bash_20250124`), the tool through which Claude requests shell commands that the application runs. Besides allowing only listed commands (`cd` is not among them), it rejects operators written as separate words:

```python
SHELL_OPERATORS = {"&&", "||", "|", ";", "&", ">", "<", ">>"}
```

Spaced chaining with `&&`, pipes and redirection are all blocked, even though other bash tool examples rely on them. Each application has to decide which commands and operators it allows and adjust the check to match. The check remains a tripwire, and isolation in a container or virtual machine is the real control.